**Q: We have a bug that engineering hasn't fixed yet and I want to tell customers about it. What format would Anthropic's customer-support plugin give me?**

Its `/kb-article` skill has a known issue template for documenting a known bug or limitation with a workaround. Three fields sit at the top: Status, Affected and Last updated. Status is one of Investigating, Workaround Available, Fix In Progress or Resolved. The sections Symptoms, Workaround, Fix Timeline and dated Updates follow.

```
# [Known Issue]: [Brief description]

**Status:** [Investigating / Workaround Available / Fix In Progress / Resolved]
**Affected:** [Who/what is affected]
**Last updated:** [Date]

## Symptoms
[What users experience]

## Workaround
[Steps to work around the issue, or "No workaround available"]

## Fix Timeline
[Expected fix date or current status]

## Updates
- [Date]: [Update]
```